**Our release job should publish each new revision of a skill and then print its history. Which calls does it make?**

Two calls against one path. Skills in the Claude Skills API are versioned, and a skill's versions sit beneath it at `/v1/skills/{skill_id}/versions`:

```http
POST /v1/skills/{skill_id}/versions
GET  /v1/skills/{skill_id}/versions
```

The `POST` is CreateVersion, which creates a new version of that skill. The `GET` is ListVersions, which lists the skill's versions and gives your job its history. Keep these apart from `POST /v1/skills` (CreateSkill), which creates a skill. Send `anthropic-version` and an API key with each request. The Skills API is out of beta and needs no beta header.